The Usage and Cost Analytics API, which reports an organization's Claude token usage and cost, is in beta. Every request to it needs an `anthropic-version` header and this beta header:

```text
anthropic-beta: analytics-usage-cost-2026-08-24
```

The SDK and the `ant` CLI (command-line interface) add both headers on their own, so developers who use those tools don't set them by hand.